A developer prototyped an escape-room puzzle designer on Claude Fable 5.2 in a personal account and saved whole conversations, reasoning included. She now wants to continue them from her studio's separate account and asks what conditions came with the model.

Claude Fable 5.2 and Claude Mythos 5.2 launched on November 9, 2026 with two data conditions.

The first concerned thinking blocks, the portions of a response that carry the model's reasoning. Blocks from either model worked only in the account that produced them or in an account linked to it. Her saved blocks would therefore work in the studio's account only if it was linked to her personal one.

The second concerned retention. Both models required 30-day data retention. Neither was available under zero data retention unless Anthropic expressly authorized it, so the studio's account had to meet that condition as well.